A twofold gap in token prices can shrink to almost nothing once finished work is counted. In Anthropic's runs on a coding subset, the pricier model at `low` effort equaled the tier below at default effort and cost only about 7% extra per solved task. A higher tier can also be poor value: Claude Fable 5.1 and the model one tier under it both largely saturate that subset, so the cheaper one tied at a fraction of the spend. Price lists reveal neither result. The metric that does is cost per completed task, measured on one's own traffic.